**Guessing a version and waiting for an error feels clumsy. Can my MCP client just ask the server which versions it speaks before doing anything else?**

Yes. Under SEP-2575 ("Make MCP Stateless", created 2025-06-18), a Model Context Protocol client MAY call the `server/discover` RPC first, before sending any other requests, to learn the server's supported protocol versions. The result includes `supportedVersions: string[]`, and the client should choose a version from that list for subsequent requests.

Servers MUST implement `server/discover`, but calling it is optional for clients. The other route is inline negotiation: send a request with your preferred version, and if the server returns an `UnsupportedProtocolVersionError`, pick a mutually supported version from its `supported` list and retry. The SEP is a Final, historical record, so rely on the current MCP specification for authoritative requirements.